# Questions and answers: bootstrap sign-in problems in Claude Desktop on 3P

*What should a working sign-in look like?*
When `bootstrapOidc` (version 1.10628.0 onward) names the organization's OpenID Connect identity provider, the user completes a browser sign-in. Claude Desktop on 3P then sends the user's token as Bearer to the bootstrap server, which is the server that returns configuration for that user.

*Why are users getting a device code instead?*
A device code on the bootstrap server's own origin is the sign-in method used when `bootstrapOidc` is unset. If the key was configured and the device code still appears, inspect the device management (MDM) profile. The key has to be a single JSON string there. A profile that uses separate values like `bootstrapOidc.clientId` makes the app drop back to the device-code flow silently.

*What exactly goes in `issuer`?*
The identity provider's discovery URL with `/.well-known/openid-configuration` left off. For a placeholder provider whose discovery URL is `https://idp.example.com/tenant/.well-known/openid-configuration`, the value is `https://idp.example.com/tenant`. Then read the `issuer` field in the discovery document. If that field ends with a slash, the configured value must end with one too, giving `https://idp.example.com/tenant/`.

*The app rejected the sign-in callback because of its referrer. What fixes it?*
The authorization URL's host is accepted as the referrer of the callback. Other hosts go in `additionalRedirectReferrerHosts`, a string of hostnames separated by spaces. The app log names the host that was rejected, so copy that hostname from the log into this attribute of `bootstrapOidc`.